Two founders are comparing notes about their Claude connector listings. Noor's language-tutoring connector carries the **Community** label and has a single address. Elias runs accounting software where each client types in their own server address. Both want Anthropic to keep their OAuth client ID and secret.

That arrangement is Anthropic-held client credentials, `oauth_anthropic_creds`. The label makes no difference: a listing can use it whether it is **Community** or **Verified**, so Noor can choose it.

Elias can't. The credentials are tied to exact server URLs, so they don't work with a **URL pattern**, the option where each customer enters their own URL and Claude checks it against a regular expression. For a URL pattern, the preferred types are a Client ID Metadata Document (CIMD), then Dynamic Client Registration (DCR), then credentials entered at connection time.